**Does turning off content capture hide skill text from scan records?**

*Q: I assumed that with content capture off, nothing from a user's skill would land in our telemetry from Claude Desktop on 3P. Is that right for skill scan records too?*

No. A scan record from Claude Desktop on third-party (3P) identifies the user and carries the name of the skill or plugin, the scan result, and the scanning model's summary when one exists. That summary can quote the skill or plugin, and the app sends it whether content capture is on or off.

If you don't want the summary stored, remove it on your side: configure your OpenTelemetry collector to drop the `scan_summary` attribute, so it never reaches your backend.